**Do plugin command paths need quoting when they contain spaces?**

No special quoting is required, according to guidance that Anthropic publishes for authors of Claude Code plugin commands. It gives a reason for each way a command can use a path: bash execution deals with spaces automatically, and `@` file references also accept paths that include them. The claim comes from the troubleshooting notes on the plugin-directory variable `${CLAUDE_PLUGIN_ROOT}` in the plugin-dev plugin's command-development skill, in the GitHub repository anthropics/claude-plugins-official.